An IP allowlist affects a Claude Enterprise MCP tunnel that connects through an HTTP forward proxy. If your organization has such a list, add an entry for the forward proxy's egress address. This prerequisite holds for any install, new or already running. A second prerequisite applies to the proxy itself, which has to allow the tunnel stack's connections to Anthropic.